One set of fields serves two kinds of Claude Tag rule in the Activity Feed. Whether the event concerns a domain entry or the hosts and paths that receive a Bundle credential, expect `action`, `hosts`, `hosts_truncated`, `methods`, `path_pattern_count`, `ports` and `ports_truncated`. A reader written for domain entry events therefore meets the same field names on a credential's rule events, namely `ccr_agent_proxy_rule_created` and `ccr_agent_proxy_rule_updated`. Access to the Claude Tag API, still in beta, is restricted to Claude Enterprise organizations.